Priya coordinates the support engineers at an online bookshop. The rotation says Tom covers Saturday, yet she remembers that he swapped with someone. She needs to see who is really covering.

PagerDuty's `GET /schedules/{id}` shows both views. According to the pagerduty-api skill in Anthropic's claude-tag-plugins repository, the response has three parts that matter here. `schedule_layers[]` holds the raw rotation config, `overrides_subschedule` carries the overrides, and `final_schedule` is what is actually in effect after overrides. Reading only the layers would show the rotation without any override applied, so Priya should look at `final_schedule`.

The `since` and `until` parameters, given in ISO-8601, scope the rendered entries, and `time_zone` is also accepted:

```
GET /schedules/{id}?since=<ISO-8601>&until=<ISO-8601>&time_zone=<zone>
```

She sets that window to Saturday and reads the name that appears.